**Connectors, IP allowlist and Bundle endpoints in Anthropic Python SDK 2.19.0**

Connectors, Connector Requests and Connector Request Blocks joined the Admin API coverage of the Anthropic Python SDK in version 2.19.0, dated 2026-12-09. Two other additions shipped alongside them. One was support for the IP allowlist, which could be read and replaced. The other was a pair of endpoint groups for Claude Tag Bundles, covering their repositories and their plugins.